Employees at a construction company finish the browser sign-in, but Claude Desktop on 3P rejects the callback, so the sign-in for the bootstrap server (the source of their per-user settings) does not complete. Samir from the help desk notices that the browser's last stop is a different host from the one where sign-in began.

The app accepts the authorization URL's host as the referrer of the sign-in callback. Other hosts can be accepted through `additionalRedirectReferrerHosts`, an attribute of `bootstrapOidc` (since version 1.10628.0) that holds space-separated hostnames. When the app rejects a callback because of its referrer, the app log names the rejected host. Samir finds it there, and the administrator adds it:

```json
{
  "clientId": "site-desktop",
  "issuer": "https://idp.example.com",
  "additionalRedirectReferrerHosts": "mfa.example.com sso2.example.com"
}
```

The change goes in the local configuration file or an MDM profile, where `bootstrapOidc` is one JSON string.